**Q: Trying to choose a Claude subscription partly for the bundled API credits. Does a bigger Team plan keep scaling up, and is Enterprise the most generous?**

No on both counts. Enterprise plans aren't eligible for the included Claude API credits at all, and neither are Free or Pro. The three eligible plans compare like this:

- **Max:** $100 USD a month
- **Ultra:** $200 USD a month
- **Team:** one pooled monthly amount based on seats, never more than $500 USD

Team credits grow with the number of seats only until the pool reaches $500 USD, and extra seats add nothing beyond that point. The discounted Team plans, Nonprofit and Scientists, are eligible and receive the same amounts as a regular Team plan.